Telling apart "uses AI" from "productively changes how software gets built" is the job of a maturity model at Netflix. The company applies the model as it scales Claude Code across 3,000+ developers. Both the developer figure and the distinction come from the description of a Code with Claude session titled "The AI-native engineer: How Netflix moves engineers up the Claude Code maturity ladder."